**How to know a Claude Code setup on Google Cloud is finished**

Two signs mark the end of the work: Claude Code replies to a message, and running `/status` inside it displays your Google Cloud project ID. Reaching that point takes one shared step and two personal ones. The project is prepared a single time, then every user arranges access for their own account, and finally every user connects Claude Code or Claude Desktop to that project. That sequence is the setup for the Google managed Claude service on Google Cloud.